**Q: My plan is to create a Workspace with the Claude API now and switch its storage region later. Can I set `workspace_geo` to "global" for the time being?**

Neither part of that plan works. In Create Workspace (`POST /v1/organizations/workspaces`, beta organization API), `data_residency.workspace_geo` is the geographic region for workspace data storage, and its only value is `"us"`. That is also what you get when you omit the field. It is immutable after creation, so it can't be changed once the Workspace exists.

The value `"global"` belongs to the two inference settings in the same object, `allowed_inference_geos` and `default_inference_geo`. Those fields deal with inference geos, whereas `workspace_geo` deals with stored workspace data.